**Pairing Session: Testing an Activity Feed Reader for a SIEM**

Two engineers are planning a job that copies the Compliance API's Activity Feed, the log of who did what and when, into their SIEM (security information and event management system).

**Priya:** Do we have to wait for a Claude Enterprise sandbox before we can run this?

**Tom:** No. The job reads only the Activity Feed, so an eligible standalone Claude Console test organization is enough. An organization admin enables the Compliance API there, and we query with a new Admin API key.

**Priya:** And if we add chat export next quarter?

**Tom:** Then the setup grows. The chat, file, project, and session endpoints take a Compliance Access Key. Testing every endpoint means a Claude Enterprise sandbox organization linked to a Claude Console organization under the same parent.

**Priya:** For now, how does a run know when to stop? I was going to compare timestamps with the clock.

**Tom:** The response tells us. We page forward by `before_id` until `has_more` is `false`, and at that point we have reached the present. We take `first_id` from that final response as the new cursor, and the following run starts from it.

**Priya:** Which fields should the mapping keep so analysts can correlate events?

**Tom:** Four from the actor and one timestamp: `actor.user_id`, `actor.email_address`, `actor.ip_address`, `actor.user_agent`, and `created_at`. Those are the join keys between `Activity` records and SIEM data.

**Priya:** Then the test has two assertions. The stored cursor equals the last response's `first_id`, and our mapping carries all five join fields through.